Reviewing the Claude Enterprise bill for his staffing agency, Gareth finds that recruiters draft routine follow-up notes on the most capable model. A memo asking them to switch changed little.

Spend is one main reason to change the default model (the one that new conversations start on) or to restrict models. Models use tokens differently, so they cost different amounts to run, and the most capable model is usually the most expensive place for routine work to happen. Most members run the model they see when they start a new task, so the default steers most of an organization's spend. A model restriction works differently: it caps what a group can spend per interaction.

Gareth has an Owner set a less costly organization default. For the recruiters, the custom role gets a subset of models that leaves out the expensive one.